Deleting a conversation is the way to remove the search data that came with it, because results are kept together with the chat that produced them. An Enterprise organization may also set custom retention policies covering every conversation, search conversations included, so check with the organization Owner to learn what applies. This describes retention in Claude's enterprise search project, "Ask Your Org," on Team and Enterprise plans.